Letting a model attach files to a web page through the Anthropic Python SDK's `browser_toolset_20260801` takes four pieces. The driver (your subclass of `BetaAbstractBrowserToolset20260801`) implements `file_upload`, `configs` switches that member on, `confirm` supplies the mandatory approval callback, and `file_policy` bounds the files, since uploads are refused when no file policy is set. `BetaLocalFilePolicy` fills the last role. In the code, `ask_user` stands for your way of asking a person.

```py
import json
from anthropic.tools.browser import BetaConfirmContext, BetaLocalFilePolicy

def confirm(context: BetaConfirmContext) -> bool:
    if context.member not in {"javascript_exec", "file_upload"}:
        return True
    page = json.dumps(context.tab_url) if context.tab_url else "an unknown page"
    return ask_user(f"Allow {context.member} on {page}?\n{json.dumps(context.input.to_dict(), indent=2)}")

browser = MyBrowser(
    backend,
    configs={"file_upload": {"enabled": True}},
    confirm=confirm,
    file_policy=BetaLocalFilePolicy(upload_roots=["/task/uploads"], download_dir="/task/downloads"),
)
```